After her setup command collects a user's choices, Aisha, who builds tools for a game studio, needs somewhere to keep them and a layout for the file.

The basic interactive command template in the plugin-dev plugin's command-development skill, written for Claude Code slash commands, saves the answers from the AskUserQuestion tool to `.claude/plugin-name.local.md`. The answers go in YAML frontmatter fields, and a Markdown summary follows:

```yaml
---
deployment_target: [answer from Q1]
environments: [answer from Q2]
features:
  auto_scaling: [true if selected in Q3]
  monitoring: [true if selected in Q3]
  ci_cd: [true if selected in Q3]
  backups: [true if selected in Q3]
---

# Plugin Configuration

Generated: [timestamp]
Target: [deployment_target]
Environments: [environments]
```

Single-choice answers each fill one field. The multi-select question, where several features can be picked, gets one field per option under `features`, set to true if the user selected it. Aisha can adapt the same layout to her own questions.